Requests from a survey-analysis product reach Claude through Microsoft Foundry, and its developer can't work out how to fetch Anthropic's file of qualifying companies there. Her draft code also fetches it anew for every client she checks.

The file is Anthropic's eligibility list for zero data retention (ZDR), used to check which end customers (the product's own clients) can be offered ZDR. The list requests are in beta (`platform-efs-attestation-2026-11-05`) and work only on the Claude API. A company on a cloud platform sends them from its organization on the Claude API.

The loop needs fixing too. The list is published in versions, and one download per version is the rule, not one per end customer.

When using the API isn't possible, the Anthropic account team can send the list as a file. She should ask them for the version's ID along with it.